**Same-name priority for connectors and plugins in Claude for Government**

A connector or plugin that an organization owner adds under the same name as an inherited one takes priority in Claude for Government. Inherited items are those the tenant added, labeled **Inherited from your tenant** on the organization-level Config page. When the two names match, the organization's version is the one that wins, and this priority applies to the members of that organization.